**Project attachments all go through the project document endpoint, right?**

Only one of the two kinds does. Claude Enterprise projects expose `project_file` and `project_doc` attachments through the Compliance API's project attachments endpoint, and the two are fetched differently.

A `project_file` attachment is handled like an upload in a chat's `files` array: send its ID to Download file content for the stored bytes, or to Get file metadata for the details alone.

A `project_doc` attachment uses the project document endpoints: Get project document content returns its plain-text content, and Get project document metadata returns only the metadata.

Check which kind each attachment is and branch on that before you build the request.